**Q: What query pattern does the TRES ERP rule skill use to count transactions for its profile?**

A: Grouped count aggregations on `subTransaction`. The tres-erp-rule-suggestions skill (TRES Finance plugin for Claude Code) sets a `groupBy` field, counts `id` under the alias `count`, sets an `aggregationLimit`, and reads `groupedAggregations { groupKey results { alias value } }`. One example, for classification tags:

```graphql
query {
  subTransaction(
    groupBy: ["tx.classification.activity"]
    aggregations: [{field: id, function: COUNT, alias: "count"}]
    aggregationLimit: 100
  ) {
    groupedAggregations { groupKey results { alias value } }
    aggregationPageInfo { hasNextPage totalCount }
  }
}
```

The `aggregationPageInfo { hasNextPage totalCount }` line appears in the tag, asset-class and wallet-by-asset-class queries. The per-wallet, financial-action and counterparty queries leave it out.